Suppose a Claude Managed Agents agent should have the built-in toolset but not its `bash` tool. Under the `managed-agents-2026-04-01` beta, a single tool is disabled with a small object holding the tool's name and a false `enabled` flag. That object is added to the `configs` array of the `agent_toolset_20260401` entry in the agent's `tools`:

```json
{
  "type": "agent_toolset_20260401",
  "default_config": { "enabled": true },
  "configs": [{ "name": "bash", "enabled": false }]
}
```